Tool-call counts, and not only spend, are what to inspect after a prompt edit that was meant to remove duplicate lookups from a Claude app. If the count has not dropped, the predicted cause is missing from the data, even when the run cost less. An eval-driven cost-reduction search applies this logic to every prompt edit, effort cut and model swap: the predicted effect must show in the measurements. The requirement is the mechanism gate, one of three pre-registered adoption gates.